**If quote-build skips a better source of hours for an operation, it records the reason on the sheet, right?**

Yes. In the Claude for Manufacturing plugin's quote-build skill, the Rung column of the internal cost sheet gives the operation's position on the hours ladder, from 1 to 4. Rung 1 is a routing, rung 2 is closed-job actuals and rung 3 is geometry-derived hours. Wherever a higher rung was refused, the same column states *why not higher*. The reasons named for this are a superseded routing (one written for a different revision than the one being quoted), actuals flagged `probable_standard`, and an unconfirmed model. An estimator can therefore see that the better source existed and why it was not used.